**How do I edit a Claude Tag Bundle's instructions, and what if I only want to update something else on the Bundle?**

Call Update Bundle with the `instructions` field, which is spelled `Instructions` in the C# and Go SDKs. The outcome depends on what the JSON body holds. Text replaces the current instructions as sent, with no trimming, so leading or trailing spaces are kept. An empty string or `null` clears the instructions. Omitting the field leaves them untouched, which is what you want when the update concerns something else. A body that replaces them looks like this:

```json
{"instructions": "Answer in short paragraphs."}
```

Update Bundle belongs to the Claude Tag API, in beta for Claude Enterprise organizations.